An open-source maintainer opened a pull request on GitHub last week during an AI-assisted session. A reviewer has now left comments, and she wants to return to the conversation that produced the pull request without hunting through her history.

Claude Code 2.1.27 added the `--from-pr` flag for this purpose. It resumes sessions linked to a specific GitHub PR, which she can identify by either its number or its URL.

The link between session and pull request comes from a second change in the same release. Since 2.1.27, sessions are automatically linked to PRs when those PRs are created via:

```
gh pr create
```

If her pull request was created that way in a session on 2.1.27 or later, she can pass its number or URL to `--from-pr` and resume the linked session.